**`CLAUDE_CODE_ENABLE_TASKS`**

`CLAUDE_CODE_ENABLE_TASKS` is an environment variable added in Claude Code 2.1.19. It relates to the new task management system that arrived in Claude Code 2.1.16, which brought capabilities such as dependency tracking. Setting the variable to `false` kept the old system in place, and the Claude Code changelog described this option as temporary.

```bash
CLAUDE_CODE_ENABLE_TASKS=false
```